**Q: I shared a Claude skill with a teammate and she says it's grayed out in her list. Did the share fail?**

The share worked. On Claude Team and Enterprise plans, a shared skill appears in each recipient's skills list grayed out until that person enables it, so your teammate needs to toggle it on. The same happens when a skill is shared with a group, which is an Enterprise-only option: every group member sees it grayed out until they enable it.

When you share with specific people, Claude also creates a link that opens the item for anyone it's shared with, and the skill shows your name as its owner.